**Q: Our Keycloak certificate comes from an internal CA. I set `ca_cert_pem` to `/etc/gateway/idp-ca.pem` on the Claude apps gateway, expecting it to be added to the trusted CAs. Is that right?**

Two parts of that need correcting. First, `oidc.ca_cert_pem` in `gateway.yaml` holds the PEM-encoded certificate authority (CA) certificate itself and not a path. To load a mounted file, use a file reference, which the gateway resolves at boot:

```yaml
oidc:
  ca_cert_pem: ${file:/etc/gateway/idp-ca.pem}
```

Second, the certificate isn't added to the existing set. For requests to the identity provider only, the Claude apps gateway uses it in place of all other trusted CAs. The field is meant for setups like yours, with Keycloak or Dex behind corporate PKI (an internal certificate infrastructure).